Speed and oversight were the two aims behind the way the Model Context Protocol (MCP) project planned to replace a Lead Maintainer who leaves. A new leader should be in place quickly, and the project's existing maintainers should act as the check on that choice, rather than an open election. Appointment by the remaining Lead Maintainers, with Core Maintainers as the fallback, was meant to deliver both. This is the succession process of SEP-2085, "Governance Succession and Amendment Procedures," created 2025-12-05 and kept as a historical record in Final status.